Retrying refused Claude batch requests on another model has stable status on seven platforms, according to Anthropic's listing. They are the Claude API, Claude Platform on AWS, Amazon Bedrock, Amazon Bedrock (bedrock-runtime), Microsoft Foundry, Claude Models on Google Cloud (Anthropic managed) and Claude Models on Google Cloud (Google managed). The pattern collects results with the stop reason `refusal` and resubmits those requests.